**Decision guide: before starting a comps sheet with the comps-analysis skill**

The comps-analysis skill in Anthropic's anthropics/financial-services repository directs Claude in building comparable company analyses ("comps"), spreadsheets that compare peer companies. Three decisions come before any number is entered.

**1. Does the job fit?** By the skill's description, the fit is good for public company valuation (M&A, investment analysis), peer benchmarking, IPO or funding-round pricing, finding over- or under-valued outliers, investment committee presentations and sector overview reports. The skill calls itself not ideal for a private company without comparable public peers, a highly diversified conglomerate, a distressed or bankrupt company, a pre-revenue startup or a company with a unique business model.

**2. What is the analysis for?** The skill has Claude ask four questions first:
- Is there a preferred format, or should the template style be adapted?
- Who is the audience: an investment committee, a board presentation, a quick reference or a detailed memo?
- What is the key question: valuation, growth analysis, competitive positioning or efficiency?
- What is the context: M&A evaluation, an investment decision, sector benchmarking or a performance review?

**3. Where does the data come from?** MCP sources are data connectors to outside providers.
- If the S&P Kensho MCP, FactSet MCP or Daloopa MCP is available, Claude is told to use them exclusively for financial and trading information and to leave web search alone.
- Only if those MCPs are unavailable does it turn to Bloomberg Terminal, SEC EDGAR filings or other institutional sources.
- Web search is never to be the primary source. The skill's reasoning is that search results can be outdated, inaccurate or unreliable and lack the audit trails that institutional-grade analysis requires, whereas MCP sources supply verified data with proper citations.